**What goes into a cease-and-desist letter drafted by the ip-legal plugin, and in what order?**

Running `/ip-legal:cease-desist --send`, the send mode of the cease-desist skill in Anthropic's claude-for-legal GitHub repository, directs Claude to build the letter in 13 parts:

1. Sender/letterhead and date
2. Recipient block
3. Re: line
4. Opening
5. The right
6. The infringing conduct
7. The legal basis
8. The demand
9. The deadline
10. Consequences of non-compliance
11. Preservation demand
12. Reservation of rights
13. Signature block

The result is a draft for attorney review, not a letter ready to send.